`/accessibility` runs an accessibility audit in Anthropic's Design plugin, which lives in `anthropics/knowledge-work-plugins`.

```
/accessibility
```

The user shares a design or a URL, and the audit covers WCAG compliance, color contrast, screen reader and keyboard navigation. What comes back is a WCAG 2.1 AA compliance report listing specific issues, their severity and remediation steps. A description or screenshot suffices standalone, while the Figma MCP connector and analytics for real usage data enhance the audit.